The Privacy Currency Watch in Anthropic's privacy-legal plugin listed 20 US states with comprehensive privacy laws in force or imminent as of May 2026: California (CCPA/CPRA), Virginia, Colorado, Connecticut, Utah, Iowa, Indiana, Tennessee, Montana, Oregon, Texas, Florida, Delaware, New Hampshire, New Jersey, Kentucky, Maryland, Minnesota, Nebraska and Rhode Island. The file says that the map grows every year and sends readers to the IAPP state law tracker for current effective dates and the most recent additions.